**What shape should my parser expect back from a create-dream request?**

*I typed `model` as a string, since that's what I send.*

Change that type, because `model` comes back as an object. Creating a dream in Claude Managed Agents (research preview, Claude API) returns the full `dream` resource with `status: "pending"`. These fields show the initial state:

```json
{
  "status": "pending",
  "outputs": [],
  "model": { "id": "claude-opus-5-6" },
  "session_id": null,
  "ended_at": null,
  "archived_at": null,
  "usage": {
    "input_tokens": 0,
    "output_tokens": 0,
    "cache_read_input_tokens": 0,
    "cache_creation_input_tokens": 0
  },
  "error": null
}
```

The resource also carries `type`, `id`, `inputs`, `instructions` and `created_at`. Make `session_id`, `ended_at`, `archived_at` and `error` nullable, allow an empty `outputs` array, and expect all four `usage` counters to start at 0.